A pharmacy graduate student has no institutional link to a trial registry or a literature database. He asks where trial facts and papers will come from in his forecast.

Anthropic's Clinical Trial Forecast skill gives a fallback order for both. Where a prompt says "clinical_trials MCP" or "clinical_trials connector", the first choice is an allowed registry connector, whose tool names may differ. Next is the registry's API v2 through web_fetch, if allowed. Last are the run's records, taken from its files or built from web search.

Where a prompt says "pubmed MCP" or "pubmed connector", the order is an allowed literature connector, then web_search or web_fetch of PubMed and journal pages if allowed, then the attached documents.

If the student allows no outside tools, the run relies on the records and documents he attached.